`max_tokens`, the request parameter that limits output length, is the value to check when choosing a request method in the Claude API Rust SDK. The dividing line is 21,333. Above that figure, `create()` (the non-streaming method) fails before the request is sent if the default timeout is in use. Such a request should be streamed with `create_stream()` instead, as this one with a limit of 64000 is:

```rust
let params = params.max_tokens(64000);
let mut stream = client.messages().create_stream(params).accumulate().await?;
```